**Reviewing a PR that adds prompt caching to our Claude integration. What test tells me whether the author marked the right block?**

Take the requests that are meant to share a cache and find the last block whose entire prefix is identical across all of them. That block is where `cache_control` belongs. If the prompt ends in a varying suffix, such as a timestamp, per-request context or the incoming message, the breakpoint goes at the end of the static prefix, and a marker on the varying block should fail review. A growing conversation is the case where the final block is fine: earlier content stays unchanged, so the next request's lookback finds the prior write, provided each turn adds fewer than 20 blocks.